A startup founder who handles his own promotion wants a checklist of the kinds of software he could hook up before he starts using an AI assistant for campaigns.

For the marketing plugin in Anthropic's GitHub repository anthropics/knowledge-work-plugins, that checklist has eight entries. The plugin is primarily designed for Cowork, Anthropic's agentic desktop application, and also works in Claude Code. It defines eight connector categories, each with a placeholder that plugin files use to mean whatever tool the user connects there:

- Chat: `~~chat`
- Design: `~~design`
- Marketing automation: `~~marketing automation`
- Product analytics: `~~product analytics`
- Knowledge base: `~~knowledge base`
- SEO: `~~SEO`
- Email marketing: `~~email marketing`
- Marketing analytics: `~~marketing analytics`

He can go down the list and match each category to a product he already uses, since any MCP server (a connector for a tool) in the category works.